**How to fine-tune Claude 3 Haiku in Amazon Bedrock, as described at the July 2024 preview**

Fine-tuning is a popular technique for improving model performance. It produces a customized version of a model, trained to excel at highly tailored workflows. Anthropic's announcement of July 10, 2024 laid out the following path for Claude 3 Haiku.

1. **Request access.** During the preview, a customer contacted its AWS account team or submitted a support ticket in the AWS Management Console.
2. **Check the launch limits.** The preview ran in the US West (Oregon) AWS Region and accepted text-based fine-tuning with context lengths up to 32K tokens. Vision capabilities were planned for the future.
3. **Prepare the training data.** The data is a set of high-quality prompt-completion pairs, which show the ideal outputs that Claude should provide for a given task.
4. **Create the custom model.** The fine-tuning API uses those pairs to build the customer's own custom Claude 3 Haiku.
5. **Test and refine.** Working in the Amazon Bedrock console or through the API, the customer tests the custom model and refines it until it meets performance goals and is ready for deployment.

On the question of who can carry out these steps, Anthropic describes the API as easy to use. It says that companies of all sizes can work with it without extensive in-house AI expertise or resources, and that fine-tuning a model this way requires no deep technical expertise.